**Claude reads an attachment but can't edit it**

A user of Claude Desktop on third-party platforms (3P) attaches a file, gets answers about its contents, and then finds that Claude is unable to modify the file, produce an artifact, or execute code. That is the expected behavior if the conversation was started with the ghost icon on the home screen. Reading attached files works there, while creating or changing files or artifacts and running code don't. Such a conversation is an incognito chat, enabled by `incognitoChatsEnabled` in version 20.10192.0 or later.